**Q: On Windows, can I put some Claude Desktop policy values machine-wide and the rest per user? I assumed the app merges HKLM and HKCU for our Claude for Government setup.**

It does not merge them. Once any value exists under `HKLM\SOFTWARE\Policies\Claude`, Claude Desktop ignores `HKEY_CURRENT_USER` entirely. Keep every value in the same registry hive as `bootstrapUrl`, the value that points the app at Claude for Government. For example, if `bootstrapUrl` sits under `HKEY_CURRENT_USER` and you add `deploymentMode` under `HKLM\SOFTWARE\Policies\Claude`, the app no longer reads that `bootstrapUrl`. For a fleet deployment, write all the values together as machine policy under `HKEY_LOCAL_MACHINE`.